Calls to the Claude API's memory tool appear in assistant messages as `tool_use` blocks whose `name` is `"memory"`. Each block's `input` holds a `command`, such as `view`, `create` or `str_replace`, and a `path`, such as `/memories`. This Python loop prints the commands and paths an agent used, where `messages` is the conversation's list of message dictionaries:

```python
for msg in messages:
    if msg["role"] == "assistant" and isinstance(msg["content"], list):
        for block in msg["content"]:
            if block.get("type") == "tool_use" and block.get("name") == "memory":
                inp = block.get("input", {})
                print(f"[memory {inp.get('command', '?')}] {inp.get('path', '')}")
```